Piping a traced `ant` command into another program does not hand that program the HTTP trace, because an ordinary pipe forwards standard output and the trace is not written there. In the Claude API's command-line tool, the request and response printed by `--debug` travel on a different stream. The two can be split into separate files, here for the beta agents listing:

```bash
ant --debug beta:agents list > agents.txt 2> http-trace.txt
```

The second file receives the trace, since the stream carrying it is stderr.